**Finding readable code before porting a worker to Elixir**

A chat-moderation dashboard is written entirely in Elixir, and its developer has decided to write the process that picks up agent jobs himself. He would like to read a finished implementation before designing his own.

What he is building is a custom self-hosted worker for Claude Managed Agents (beta, header `managed-agents-2026-04-01`) that calls the Environments Work endpoints directly. The SDK workers' source code serves as the reference, in three GitHub repositories under `anthropics`:

- Python: `anthropic-sdk-python`, in `src/anthropic/lib/environments`
- TypeScript: `anthropic-sdk-typescript`, in `src/lib/environments`
- Go: `anthropic-sdk-go`, in `lib/environments`

He can read whichever language he knows best. A custom worker has to do what these workers do, which includes acknowledging work items, sending heartbeats, downloading the agent's skills, running only the tool calls that the session's permission policy allows, returning results, and stopping each item at the end.